**Questions an Organization Admin asks before disabling a CMEK on Claude Platform**

A customer-managed key (CMEK) is a key held in your own AWS KMS, Google Cloud KMS, or Azure Key Vault, which Anthropic uses to encrypt a workspace's data. Access comes through Enterprise Frontier Safeguards (in beta) or Enterprise Data Controls, or by contacting your Anthropic account team.

*Does traffic stop the moment I revoke or disable the key?*
Not necessarily. Provided the key has already taken effect on the workspace, requests may go on succeeding for as long as an hour. Past that point, requests to the workspace fail.

*What can Anthropic still read?*
After the key stops working, Anthropic has no way to decrypt the data under it. That lasts until you turn the key back on or give Anthropic access to it again. A small set of records stays outside the key.

*Is deleting the key just a stronger form of disabling it?*
No. A disabled key can be re-enabled, but a deletion can't be undone.

*Will anyone hear from Anthropic?*
Usually, by email. The message normally goes to the members of your organization who can manage encryption keys. Two platforms differ: on Claude Platform on AWS and on Claude Models on Google Cloud (Anthropic managed), it usually goes to the person who completed your organization's setup.

*How do I bring the workspace back?*
Re-enable the key, or restore Anthropic's access to it.

*Does recovery put everything back where it was?*
Two things carry on regardless. Requests that failed while the key was off aren't retried, so any that still matter have to be sent again. Retention periods also don't pause: they keep running for the whole time the key is off.